A one-time card, capped at the amount the user has approved, is the means of payment in a beta feature announced on October 21, 2026. Approval comes first, through the mobile app of Link, Stripe's digital wallet, or at app.link.com. After that, the purchase is paid with the limited card by Claude Duet.